"Not uploaded yet," says the sync job of a hiking-trail guide app, and it sends the same trail PDF to Claude Platform again. Its duplicate check builds a set of known filenames from `client.files.list().data`, and many stored names are missing from that set.

The cause is `.data`. When listing files stored with the Files API, that attribute holds the first page of results only. Looping over the list result itself makes the Python SDK auto-paginate, meaning that it fetches every page without extra code:

```python
known = set()
for f in client.files.list():
    known.add(f.filename)
```

Reading `.data` is right only when the first page is all that's wanted.

The Files API is out of beta: `client.files` takes no beta header and needs SDK 0.124.0 or later. It isn't available on Amazon Bedrock or Google Vertex AI.